Bypassing the `cma-server` Service means that your load balancer has to do the Service's job of avoiding servers that aren't ready. In self-hosted Claude Managed Agents on Kubernetes, such a balancer checks every pod and passes over one that responds with `503`, using the path `/cma-server/readyz`. A different question is whether the TLS front end works from outside the cluster. For that, a body of `{"status":"ok"}` is the expected reply to `curl -s https://<host>/cma-server/healthz`.